`document` blocks carry PDFs in Claude requests, and the token counting endpoint (`messages/count_tokens`) accepts them in one form: base64-encoded data. The PDF has to meet the same PDF requirements that the Messages API applies when creating a message. A `document` block whose source type is `url` or `file` is not supported for counting and returns an `invalid_request_error`, even though the Messages API accepts those sources. Encode the document as base64 and put it in the block's `source` to obtain an `input_tokens` estimate.